**Why a setting may not apply in a `-p` run**

When a setting seems to have no effect during a Claude Code run launched with `-p`, a broken settings file may be the cause: a whole file can fail to load, or entries can be skipped. Claude Code reports the problem, so look for `These settings entries were skipped`, `These settings files have errors`, or the phrase `did not load, so nothing in them is in effect`.